**Q: I want progress bars for files sent through chat in my Zoom Video SDK for Web app. What do I listen to?**

There is one event per direction: `chat-file-upload-progress` fires during a file upload and `chat-file-download-progress` fires during a file download. Both carry `fileName`, `fileSize`, `progress` and `status`. The upload payload adds `receiverId` and an optional `retryToken`, while the download payload adds `fileUrl`, an optional `fileBlob` and `senderId`. The partner-built Zoom plugin for Claude lists these shapes in its events reference:

```typescript
client.on('chat-file-upload-progress', (payload: {
  fileName: string;
  fileSize: number;
  progress: number;
  status: ChatFileUploadStatus;
  receiverId: number;
  retryToken?: string;
}) => {});

client.on('chat-file-download-progress', (payload: {
  fileName: string;
  fileSize: number;
  progress: number;
  status: ChatFileDownloadStatus;
  fileUrl: string;
  fileBlob?: Blob;
  senderId: number;
}) => {});
```

The `status` types differ: `ChatFileUploadStatus` for uploads and `ChatFileDownloadStatus` for downloads.